The effort/model ceiling estimates the most a Claude API workload could save by changing its effort level or its model. It is derived by taking the tradeoff curves that Anthropic publishes on the Cost Optimization page and applying them to the places where spend is most concentrated. The figure is reported as a range. A single number would be misleading, because how much quality the change costs stays unknown until an eval, a test of output quality on the project's tasks, has been run.